When the console of a self-hosted Claude Managed Agents server shows no risk detection, two things to check are the release and the configuration. A server whose release lacks the feature needs an upgrade to a release that has it. A server configured to keep it off needs that configuration removed. Docker Compose users delete any `CMA_RISK_DETECTION__SERVE` line in `.env` and then restart. In the settings file, the entry to take out, before applying the change, is `risk_detection.serve` set to `false`.